**What counts as a credential in the C# SDK v13?**

*Upgrading the `Anthropic` package to 13.0.0. I hear clients get "one credential" now. One of what, exactly?*

In C# SDK v13, which uses Claude API version `2026-10-21`, the credential is `ApiKey`, `AuthToken` or `ClientOptions.Credentials`. A client holds just one of the three, because an API key and an authentication token now share the `Authorization` header. v12 sent a key and a token in separate headers when both were present.

Setting a second credential throws an `ArgumentException`, though `null` isn't counted:

```csharp
// v13: throws ArgumentException
AnthropicClient client = new() { ApiKey = apiKey, AuthToken = token };
```

```csharp
// v13: one credential
AnthropicClient client = new() { AuthToken = token };
```